**Q: I'm new to this and often only have a name, like a .eth domain. Can the Nansen plugin for Claude still work from that?**

Yes, resolving names is one of the things that the Nansen plugin does. Nansen is a crypto and blockchain analytics plugin in the Claude marketplace, and its listing says it can "find a token, entity, address label, or .eth/.sol domain before digging in." Four kinds of name can be found this way: tokens, entities, address labels, and domains ending in .eth or .sol. The lookup is meant as a first step, so a user can have Claude find the name and then move on to the plugin's token or wallet analysis.